**Where the model and messages belong when Go code runs Claude's tools**

Setting the model, token limit and conversation for an automated tool loop in Go takes one level of nesting. Those fields live in an inner struct, `BetaMessageNewParams`, placed inside `anthropic.BetaToolRunnerParams`. Pass the tool slice first and the outer struct after it to the beta `NewToolRunner`. For the last message, call `RunToCompletion` and check the error it returns. `client`, `ctx` and both tools are created beforehand.

```go
params := anthropic.BetaToolRunnerParams{
	BetaMessageNewParams: anthropic.BetaMessageNewParams{
		Model:     anthropic.ModelClaudeOpus5_6,
		MaxTokens: 1024,
		Messages: []anthropic.BetaMessageParam{
			anthropic.NewBetaUserMessage(anthropic.NewBetaTextBlock(
				"What's the weather like in Paris?",
			)),
		},
	},
}
runner := client.Beta.Messages.NewToolRunner(
	[]anthropic.BetaTool{getWeather, calculateSum}, params)

finalMessage, err := runner.RunToCompletion(ctx)
if err != nil {
	log.Fatal(err)
}
```